In a flashcard app's Python backend, one function has an awkward habit: it builds a second Claude API client just so the "give me a hint" button can fail fast and try more often than the deck-generation code does.

The Anthropic Python SDK offers `with_options()` for this. Chained in front of a call, it overrides client settings such as `timeout` (a float in seconds) and `max_retries` for that call alone:

```python
import anthropic

client = anthropic.Anthropic()

hint = client.with_options(timeout=5.0, max_retries=5).messages.create(
    model="claude-opus-5-6",
    max_tokens=1024,
    messages=[{"role": "user", "content": "Give a hint for the word 'mariposa'."}],
)
```

The hint request runs with a 5-second timeout and 5 retries. The `client` object is not mutated, so deck generation through `client.messages.create(...)` keeps the SDK defaults of 10 minutes and 2 retries, and the extra client can be deleted.